**Q: Our Claude Desktop skills and plugins showed up in Claude Code in the terminal. Is that expected, and can we stop it?**

It's expected. For third-party (3P) deployments, Claude Desktop v20.24353.0 (2027-01-05) added Claude Desktop's skills and plugins to Claude Code 2.1.359 in the terminal, on the same cloud account or gateway. Without the Enterprise Admin Console, most remote connectors came along too.

To opt out, set three keys in Claude Code's managed settings:

* `syncClaudeAiSkills` to `false`
* `syncClaudeAiPlugins` to `false`
* `disableClaudeAiConnectors` to `true`

If this is your first managed setting, follow "Add a key to Claude Code managed settings" in the docs, because adding it can turn off other policies.